Sofia has inherited a finished native bridge from a colleague and now has to wire it into the C# window of an interview-scheduling tool. She wants to know what to call, and in what order.

The Zoom plugin's UI Integration Guide for Zoom Video SDK Windows (anthropics/knowledge-work-plugins) lists the sequence for the C# layer of a WinForms app:

1. Create `new ZoomSDKInterop()`, the high-level C# wrapper, which creates the C++/CLI `ZoomSDKManager`.
2. Subscribe to events such as `SessionJoined`, `PreviewVideoReceived` and `RemoteVideoReceived`.
3. Call `Initialize()` to initialize the SDK.
4. Call `JoinSession(...)` to join.
5. Call `StartVideo()` to start the camera and preview.

The guide's `MainForm.cs` covers the first three steps:

```csharp
_zoomSDK = new ZoomSDKInterop();

// Subscribe to events
_zoomSDK.SessionJoined += OnSessionJoined;
_zoomSDK.PreviewVideoReceived += OnPreviewVideo;
_zoomSDK.RemoteVideoReceived += OnRemoteVideo;

_zoomSDK.Initialize();
```

The event subscriptions come before `Initialize()`.